A video-rendering service waits on long agent runs, and its listener crashes with a timeout error that its API error handler doesn't recognize. Some runtimes raise their own error when an open stream times out.

The TypeScript reference custom tool loop for Claude Managed Agents (beta, SDK 1.19.0 or later) therefore reconnects after any failure of an open stream, but is selective about errors while connecting. In outline:

```typescript
while (true) {
  let stream;
  try {
    stream = await sessions.events.stream(session.id);
    try {
      for await (const event of stream) track(event);
    } catch (error) {
      console.log(`Stream failed, reconnecting: ${error}`);
    }
  } catch (error) {
    if (!(error instanceof Anthropic.APIError)) throw error;
    const status = error.status ?? 500;
    if (status < 500 && ![408, 409, 429].includes(status)) throw error;
  } finally {
    stream?.controller.abort();
  }
  await sleep(1000);
}
```

`sessions` is the client's `beta.sessions`, `track` handles events, and `sleep` is a promise timer. Connection errors retry only on 5xx, 408, 409, 429 or a missing status. Each stream is aborted, and attempts are 1 second apart. Exit checks and history replay are omitted here.